Turning thinking off on the current Haiku depends on the effort level. Sending `thinking: {type: "disabled"}` works while `effort` is `high` or lower, a condition that the default of `medium` meets. A request that leaves thinking unset gets adaptive thinking, the only thinking mode on offer. These rules, along with an `effort` range that starts at `low` and ends at `max`, describe Claude Haiku 5.5.